**Status line not appearing in Claude Code: first checks**

The status line is the bar at the bottom of Claude Code that displays a configured script's output. When it is configured but nothing shows, verify that the script is executable:

```bash
chmod +x ~/.claude/statusline.sh
```

Next, confirm that the script writes to stdout rather than stderr, and run it manually to see that it produces output. The bar also stays blank in a folder you haven't trusted, or when the script fails.